# Two encryption messages compared: which repair does the log call for?

An old release of self-hosted Claude Managed Agents can report either of two encryption problems during a rollback or restore. One follows a key rotation, and the other follows the addition of a key during an upgrade.

| | `sealed under a different encryption key` | `no encryption key is configured` |
|---|---|---|
| Platform | Kubernetes or Docker Compose | Docker Compose log |
| What the old server lacks | The keys from your encryption key rotation | The key that you added during the upgrade |
| Where to edit | `cma-server-keys` Secret, or the old `.env` | The old `.env` |
| Final action | Start the old server again | Redeploy the old release |

**First message.** Put your newest key in `CMA_STORE__CREDENTIALS_ENCRYPTION_KEY`. The value of `CMA_STORE__CREDENTIALS_ENCRYPTION_KEYS_RETIRING` depends on the operation. A restore needs the encryption key that was in use when you took the backup, and a redeploy reuses the new release's value if it has one.

**Second message.** Copy the `CMA_STORE__CREDENTIALS_ENCRYPTION_KEY` line from the new `.env` to the old `.env`, and run `docker compose down` in the old Compose directory. The procedure also encrypts any unencrypted secrets that remain, since a server with a key can't use them. The new release does that work, so run these commands in the new Compose directory:

```bash
docker compose up --build -d cma-server
docker compose exec cma-server sh -ec '
  case "$(uname -m)" in x86_64) plat=linux_amd64 ;; aarch64) plat=linux_arm64 ;; esac
  exec "/opt/cma-server/bin/$plat/cma-server" reseal -config /etc/cma-server/config.yaml'
```

The `reseal` command runs inside the `cma-server` container, and `$plat` resolves to `linux_amd64` for x86_64 or `linux_arm64` for aarch64. Redeploy the old release after it.